After copying a half-finished protocol project to a new laptop, a medical writer wants to know which saved files must come along before the treatment sections can be written. The clinical-trial-protocol skill in the anthropics/healthcare repository keeps its progress in "waypoint" files, and its Step 3, which generates protocol Sections 6-7, requires four of them:

```
waypoints/intervention_metadata.json
waypoints/01_clinical_research_summary.json
waypoints/02_protocol_foundation.md
waypoints/02_protocol_metadata.json
```

Two of the files carry conditions. `intervention_metadata.json` must contain the `protocol_template` field from Step 2, and `02_protocol_metadata.json` must show `step_2_status: "completed"`. The foundation file holds Sections 1-5, which Step 2 produced. The writer should confirm that all four files are present and that both fields are set, because Step 3 builds the intervention sections from these inputs.